**Rotate Tunnel Token with curl**

Rotate Tunnel Token, a deprecated beta endpoint of the Claude Admin API, replaces an MCP tunnel's token when called like this:

```bash
curl https://api.anthropic.com/v1/organizations/tunnels/$TUNNEL_ID/rotate_token \
    -X POST \
    -H 'anthropic-version: 2026-10-21' \
    -H 'anthropic-beta: mcp-tunnels-2026-05-19' \
    -H "Authorization: Bearer $ANTHROPIC_API_KEY"
```

`$TUNNEL_ID` holds the Tunnel's ID, and `$ANTHROPIC_API_KEY` is sent as a bearer credential. The call works only during the migration window; new integrations should use `/v1/tunnels` on the Claude API.